Claude Opus 5.6 and Claude Sonnet 5.6 return a 400 error when a structured outputs schema contains a keyword that is not part of JSON Schema. OpenAPI's `nullable` and a custom `x-order` are examples. Such keywords can enter through Pydantic's `json_schema_extra`, Zod's `.meta()` or an MCP server's schema. The SDKs leave them in place in strict tools (`strict: true`) and in raw schemas.